A skill can be installed, appear in the list of available skills, or have its text enter the context through preloading, a hook or an ordinary file read, and still register no usage in Claude Enterprise analytics. Usage is recorded only on explicit activation: an invocation by the model or by the user's slash command that reads the skill's instructions into context. This rule governs both `invocation_count` and `distinct_user_count` in Get Skill Usage, the beta Claude API endpoint at `GET /v1/organizations/analytics/skills`, which needs an API key with the `read:analytics` scope.